A bare `&` after the child command in a Claude Code self-hosted runner's wrapper script severs the child's stdin, the channel on which the runner delivers token rotations. This is the form to avoid:

```bash
"$CLAUDE_RUNNER_CLAUDE_BIN" "$@" &
```

The failure is delayed. The session looks healthy until the initial OAuth token's lifetime of roughly 30 minutes runs out, and from then on every API call that uses the token fails with `401 authentication_error`. Self-hosted environments are in public beta on Team and Enterprise plans.